**What can a one-turn system reminder contain, and can I delete it later?**

*I use system messages with `clear_at: "next_user_message"` in the Claude Messages API. Once one has cleared it isn't shown anymore, so I prune it from history. Also, can it remove a tool for that turn?*

Neither is allowed. These turn-scoped system messages, enabled with the `mid-conversation-system-clear-at-2026-08-21` beta header, hold text only. They cannot carry `tool_addition`, `tool_removal`, `output_config`, or `cache_control`. For tool changes or `output_config`, use a separate system message without `clear_at`. After a turn-scoped message clears, keep it in `messages` byte-for-byte on every later request. On models with preserved thinking, dropping or rebuilding it makes later thinking blocks fail the prefix check, and the request can return a 400 error. Keeping it adds no input tokens once it has cleared.